Two Claude API applications can share the same mean time between requests and still hit the prompt cache at different rates: one spaces its calls evenly, while the other sends clusters separated by long silences. A check of whether that mean is shorter than the cache's time to live (TTL) gives both the same verdict. A TTL walk over sorted timestamps or the Poisson formula `1 - e^(-lambda·TTL)`, with lambda in requests per second, is a better estimate than this average-gap comparison.